**Finding out which scheduled Managed Agents firings failed**

To see why a Claude Managed Agents deployment did not produce a session, list its firings and apply the filter `has_error=true`:

```
GET /v1/deployment_runs?deployment_id=…
```

Failures show an `error.type` such as `session_rate_limited_error`, `agent_archived_error` or `environment_archived_error`, where successes show a `session_id`. Rate limiting does not cause a retry on the spot: the trigger is logged and tried again when the schedule next comes round. Whether a firing was scheduled or manual appears in `trigger_context:{type:"schedule"|"manual", scheduled_at}`. Each such record is a deployment run, with an ID of the form `drun_…`.